Sixty-four domains is the ceiling for one web filter list in Claude Managed Agents, and one domain is the floor. A single entry may run to 255 characters but cannot be blank. Merging two lists calls for removing repeats first, because a duplicate gets the list rejected. This entry fails for that reason:

```json
{ "type": "web_search", "name": "web_search", "enabled": true, "allowed_domains": ["arxiv.org", "arxiv.org"] }
```

These limits govern `allowed_domains` and `blocked_domains` on both `web_search` and `web_fetch`.